**`sed` in-place edits and piped input in Claude Code 2.1.0**

`sed` in-place edit commands, which change a file directly from the shell, got a new presentation in Claude Code 2.1.0 (January 7, 2026): they rendered as file edits with a diff preview. The same version improved reliability for piped input, where another command's output is passed to `claude`:

```bash
cat refactor.md | claude
```